**Which region an external key is used in**

The region where a Claude API external key gets used is chosen by the config's data residency geo. No value other than `us` is supported, so a request to the beta endpoint `POST /v1/organizations/external_keys` either passes `"us"` or leaves the setting out, since it is optional. In Create External Key, the body parameter that holds this data residency choice is `geo`.